A CNC programmer is asked to sanity-check machining times on a quote and wants to know where each number came from and how wide the uncertainty is.

Step 9, the hours step of the `rfq-to-quote` skill in the Claude for Manufacturing plugin, is built to show both. It runs through the `quote-build` skill, and Claude is told to load `../quote-build/SKILL.md` and `../quote-build/reference/hours-ladder.md` first. Two paths feed it. The CAM path is used where Fusion Manufacturing and the plant's cutting data exist, and the feature path runs always. The result is setup hours and run minutes for each operation, given as low, expected and high values, each labelled with its basis. Each toolpath is verified by geometry. The programmer can read an operation's label to see what its figure rests on.